**Code review: a retry loop around List Connectors**

This bash script calls the Claude API's List Connectors endpoint (`GET /v1/organizations/connectors`), which returns the remote MCP servers that an organization has added for its members. The Connectors API is a beta limited to Claude Enterprise organizations. Claude Platform (Claude Console) organizations and those with HIPAA readiness enabled have no access.

```bash
until curl -f https://api.anthropic.com/v1/organizations/connectors \
    -H 'anthropic-version: 2026-10-21' \
    -H "Authorization: Bearer $ANTHROPIC_API_KEY"
do sleep 5; done
```

**Comment 1: the beta header is missing.** The bearer token in `Authorization` and `anthropic-version: 2026-10-21` are correct, but every request also needs `anthropic-beta: ce-connectors-2026-09-16`. Without it the response is `404`, so this loop never ends.

**Comment 2: not every failure is worth repeating.** The endpoint's one specific error code, `too_many_connectors`, arrives with HTTP status 400. For an unfiltered request like this one, it means that the organization has more connectors than the endpoint can list, and a retry will not help.

**Comment 3: the error body is discarded.** The `-f` flag hides the body, yet the code sits there, in `error.details.error_code`. Since the general HTTP errors of the Claude API are also possible, the script must read that field to tell the cases apart.

Suggested revision:

```bash
body=$(curl -s https://api.anthropic.com/v1/organizations/connectors \
    -H 'anthropic-version: 2026-10-21' \
    -H 'anthropic-beta: ce-connectors-2026-09-16' \
    -H "Authorization: Bearer $ANTHROPIC_API_KEY")
code=$(echo "$body" | jq -r '.error.details.error_code // empty')
if [ "$code" = "too_many_connectors" ]; then
  echo "$body" >&2
  exit 1
fi
```

The revision prints the body and stops when it sees `too_many_connectors`. Handling for the general HTTP errors still has to be added.